Workspace membership on Claude Platform adds access without taking any away. A service account added to a workspace can still use the Default Workspace, and so can a user whose organization role allows API access, since the Default Workspace is open to all of them. For custom Skills (Agent Skills you upload) that must stay separate, create a dedicated workspace and reach it only with keys scoped to that workspace.